Microsoft Foundry comes in two hosting options, and they carry different model lists for compaction and preserved thinking, a Messages API beta that can keep thinking blocks valid in turns after an API-written summary. The option hosted on Anthropic includes five models that the option hosted on Azure does not list: Claude Fable 5.2, Claude Fable 5.1, Claude Mythos 5.2, Claude Mythos 5.1, and Claude Opus 5.6. The other four supported models appear under both.